When a refused Claude API request ran in fast mode, a retry redeeming its fallback credit token (beta) may drop the setting, or keep it if the fallback model offers fast mode. A request that didn't use fast mode can't gain it on the retry. The setting in question is `speed: "fast"`. One other field has no option to stay and has to be taken out of the retry: `fallbacks`.